Instructions stored in a subfolder of a Claude Agent SDK agent's working directory are not part of what loads when the session begins; they are read on demand. Instructions stored in a folder higher up the tree behave the other way and are in context from session start. This timing split applies to parent-directory and child-directory `CLAUDE.md` files, measured from the `cwd` option, and neither group loads unless `"project"` is one of the setting sources (`settingSources` in TypeScript, `setting_sources` in Python).